Business verification, orders, and instant risk signals from Middesk can be brought into Claude by way of Middesk's hosted MCP server. The package that does this is the Middesk plugin, which appears among the plugins in the Claude marketplace at claude.com/marketplace/plugins/middesk. Its one-line summary reads: "Business verification, orders, and instant risk signals from Middesk, via Middesk's hosted MCP server."